**A blocked connector tool that looks active on a phone**

In the mobile connector settings on iOS or Android, a Claude Enterprise member with the "Custom" role may see a tool that appears active even though it is blocked for them. That appearance can persist until interface updates ship, and it doesn't grant access. Claude has no view of the tool, and any call to it is rejected. Claude Mobile is one of the surfaces where custom-role connector permissions are enforced.